Marta's team ported a customer support bot to Claude by pointing its existing OpenAI-style code at the Claude API's OpenAI-compatible endpoint, `POST /v1/chat/completions`. She now wants those calls on her tracing dashboard, but her saved search for `anthropic.messages.create` doesn't match them.

She needs a different span name. A span is the OpenTelemetry record of one step of work, and the Claude API emits one named `anthropic.chat.completions.create` for each authenticated request to the OpenAI-compatible endpoint. Like other API spans, it has the `service.name` value `claude-platform`.

Much of her dashboard logic carries over, because this span matches the API's `anthropic.messages.create` span except for its source, its children and a few attributes. When Marta expands one in her trace viewer, its children are `anthropic.model_request` spans, one for each model request.